**The `read:claude_code_managed_settings` scope**

`read:claude_code_managed_settings` is the scope that an organization-level Admin API key needs in order to call `GET /v1/organizations/claude_code/managed_settings/rbac_groups`. With such a key, the caller can list the RBAC Groups that have Claude Code managed settings, highest precedence first. The key alone is not sufficient: the Claude Code Managed Settings API is a beta for Claude Enterprise organizations only, and each request must also send the header `anthropic-beta: ce-claude-code-managed-settings-2026-10-06`.